**Quick one: which call attaches a resource to a Claude Managed Agents session, and how do I take it off again later?**

Attach it with `add`. Session resources have no `create` method, which surprises people who are used to `sessions.create` or `agents.create`.

```
Python / TypeScript:  client.beta.sessions.resources.add
Go:                   client.Beta.Sessions.Resources.Add
```

For removal, use `client.beta.sessions.resources.delete` (`Delete` in Go). Archiving isn't an option at this level: the session itself has an `archive` method, but its resources don't. The remaining methods on session resources are `retrieve`, `update` and `list`, which the Go SDK names `Get`, `Update` and `List`.